# One key, two dialogs: comparing the Claude Console and claude.ai flows

Administrators who have registered a Google Cloud KMS key as a customer-managed encryption key (CMEK) in one Claude product often assume the other behaves identically. The dialog boxes resemble each other, but the point of no return falls in a different place.

Both flows begin with **Add key** under **Encryption keys** and a **Display name**. Both end by checking that the key has the **Organization label** shown in the dialog box, pasting the key's full resource name into **Key resource name**, and clicking **Add**.

| | Claude Platform | Claude Enterprise |
|---|---|---|
| Location | Data retention page, Claude Console | Data and privacy page, **Organization settings**, claude.ai |
| Provider choice | Select **Google Cloud KMS** and **Continue** if asked | Select **Google Cloud KMS** along with the name |
| Checkbox for having read the CMEK documentation | When attaching to a workspace | Before **Continue** |
| Step that can't be undone | Attaching to a workspace | Adding the key |

On Claude Platform, **Add** is followed by **Verify** and then a separate attach step. On Claude Enterprise, adding is the commitment. In either case the committed key can't be removed or replaced, and its deletion leaves Anthropic unable to recover the protected data.

Two situations modify the picture. Teams on Claude Models on Google Cloud (Anthropic managed) use the Claude Platform column as it stands. And a Claude Platform organization with legacy zero data retention (Legacy ZDR) needs extra clicks when attaching: choose the workspace, select **Standard data retention** to make **Encryption key** visible, and after **Save** click **Accept** on the data retention terms.